**Identifying your Azure account to a Claude Code GitHub Actions workflow**

Signing in to Azure from a Claude Code GitHub Actions workflow that uses Microsoft Foundry takes three identifiers: which Microsoft Entra application to act as, which Entra tenant it is in, and which Azure subscription to use. Each is stored as a GitHub repository secret. Put the application's client ID in `AZURE_CLIENT_ID`, the tenant ID in `AZURE_TENANT_ID`, and the subscription ID in `AZURE_SUBSCRIPTION_ID`. The workflow authenticates with GitHub's OpenID Connect (OIDC) token, so the repository stores no long-lived Azure credential.